**Q: Can someone lay out how `effort` interacts with prompt caching on the Claude API? I keep reading contradictory things.**

The answers differ because three cases exist.

1. **Sending the model's default explicitly.** This is the same as omitting `effort`, so it does not break the cache.
2. **Changing top-level `effort` between requests.** Treat this as starting the prompt cache over.
3. **A per-message effort change.** The cache is kept only where the model and the `thinking` setting your code sends both accept the change. Otherwise the request returns a 400.

The third case has two conditions, so a supported model alone is not enough. Check your model together with your `thinking` setting against Anthropic's Per-message Effort page before relying on it.